A small studio is adding dialogue generation to a puzzle game and has an ordinary AWS account. Before planning around a particular Claude model, the lead programmer needs to know which ones the studio is eligible to use through Amazon Bedrock.

Eligibility on Amazon Bedrock is decided model by model. These six are open to all Amazon Bedrock customers:

* Claude Fable 5.1
* Claude Fable 5
* Claude Opus 4.8
* Claude Sonnet 5
* Claude Opus 4.7
* Claude Haiku 4.5

Any of them is a choice the studio qualifies for. If the programmer wants a Claude model outside this list, its criteria appear on the Amazon Bedrock model access page in the AWS console, at `https://console.aws.amazon.com/bedrock/home#/modelaccess`. Calling Claude in Amazon Bedrock on the `bedrock-mantle` endpoint also requires model access to be enabled in the account for the chosen model.